**Why a second extraction can fix a server that won't launch**

The server container of self-hosted Claude Managed Agents needs the release's binaries to be executable by other users. Unpacking the release archive in a shell with restrictive file-creation defaults removes that permission, which leaves the container unable to start the binaries. Extracting the archive again under a more permissive setting is the remedy. The setting responsible is the umask: anything stricter than `022` causes the failure, and `022` is the value to set before re-extracting.